**Detecting memory changes without the content**

Telling whether a memory (a text document in a memory store) has changed does not require downloading its text. Even when `view=basic` leaves `content` as `null`, the Anthropic Terraform provider's `anthropic_beta_memory` data source still reports two values: the content's size in UTF-8 bytes and its hash. These always-populated attributes are named `content_size_bytes` and `content_sha256`.

```hcl
view = "basic"
```